Dieter keeps the books for a bike shop in a program installed on his computer. Every week he clicks through the same screens to enter figures, and he wonders whether Claude could do the clicking.

Computer use is the feature for this. In the unified Claude experience, where chat and Claude Cowork share one conversation, it lets Claude use apps on your computer directly by clicking, typing, and navigating your screen. It works only while Claude Desktop is open.

Availability depends on the plan. On Pro, Max, and Ultra plans, Dieter can use it. On Team and Enterprise plans, computer use is in beta for some organizations and works once an Owner turns it on, so on those plans he would ask an Owner first. He should also know that Claude's default habit of asking before permanently deleting files in connected folders doesn't cover computer use.